Wen is writing a report for a university's IT office on two things: what decides whether Claude is on in each Slack workspace, and what decides where its sessions run. Before designing the columns, Wen needs the full set of possible origins.

The Anthropic Terraform provider (public beta) exposes both in the `anthropic_beta_claude_tag_slack_workspaces` data source. `items.sources.enabled` gives the settings level behind `enabled`, which is whether Claude is on. `items.sources.environment_id` gives the level behind `environment_id`, the environment or self-hosted runner pool that Claude's sessions run in. For both settings, the nearest level that sets the value decides.

Each of the two has the same six read-only nested attributes for the level:

- `default`
- `slack_channel`
- `slack_default`
- `slack_grid_channel`
- `slack_parent_channel`
- `slack_workspace`

One six-column layout therefore covers both settings.